`antwork` is the skill that acts as router for the Antwork social-media toolkit, part of the Antwork plugin for Claude. It is meant for cases where the user wants a multi-step Antwork workflow run through the plugin's MCP connector. Examples given in its description include a content calendar, repurposing one piece across platforms and a campaign.